A preflight and debugging checklist described as taking 5 minutes is the operations resource offered for Android apps built with the Zoom Video SDK. It comes with `zoom-video-sdk-android`, a skill for custom real-time video sessions in the partner-built Zoom plugin for Claude, hosted in Anthropic's `knowledge-work-plugins` GitHub repository. The skill's `SKILL.md` links to that checklist in its "Operations" part, under the file name `RUNBOOK.md`.